**Q: Two VS Code extension questions. Are links that open Claude Code limited to 5,000-character prompts? And why does installing a plugin ask me fewer questions?**

Claude Code 2.1.337 (December 4, 2026) changed both. It made `vscode://anthropic.claude-code/open` links accept prompts over 5,000 characters again, so a longer prompt in such a link worked once more.

For plugins, the release changed installs in the VS Code extension to ask only for required options that have no default. An option that is optional, or that is required but has a default value, no longer produced a question during the install. The release also dropped the restart banner that appeared after saving those options.